The cost spreadsheet at a podcast summarizing service assumes a fixed number of tokens per hour of transcript, measured on Claude Sonnet 4.6. The team plans to move to Claude Fable 5 and wonders whether the old figure still works.

It does not carry over. Claude Fable 5 and Claude Mythos 5 launched on June 9, 2026 with the tokenizer introduced with Claude Opus 4.7. A tokenizer is what splits text into tokens, and this one produces roughly 30% more tokens for the same text than models before Claude Opus 4.7. Multiplying the spreadsheet by 1.3 gives only an estimate, because the exact increase depends on the content and workload shape.

For a real number, send representative transcripts and prompts to the token counting API with `model: "claude-fable-5"`. The counts it returns reflect the newer tokenizer and can replace the old per-hour figure.